CreateMemoryStore takes three fields, `name`, `description` and `metadata`, and creates a memory store in Claude Managed Agents (beta). A memory store is workspace-scoped memory that survives across sessions. The operation is `POST /v1/memory_stores`, sent with the `anthropic-beta` header value `agent-memory-2026-07-22`; adding `managed-agents-2026-04-01` to the same request returns a 400. The text documents that the store holds, called memories, are added through a different operation, CreateMemory, which uses the path `/v1/memory_stores/{memory_store_id}/memories`.